Because the billing service at a music label makes its own HTTP calls with no client library, its developer sets every header by hand. The service is being extended to put artist budget codes on claude.ai projects, while a teammate prototypes the same calls with the Python SDK.

Those codes are Claude Enterprise project tags, and the feature is in beta. Every request to the project tag endpoints must send `ce-project-tags-2026-10-09` in the beta header, so the hand-built service adds it to reads and writes alike. The teammate has less to do: the SDK and the `ant` CLI send the header automatically. Anyone using either one needs its latest version, so the teammate upgrades before writing code such as this:

```python
client = anthropic.Anthropic()

for tag_key in client.beta.organization.apps.project_tag_keys.list():
    print(f"{tag_key.key}: {tag_key.id}")
```